Sofia is writing unit tests for a tool that displays group details from her Claude Enterprise organization. She needs realistic mock data, including a label, an origin value and two dates, and she does not want to guess at their format.

The example response of the Claude API's Get RBAC Group endpoint, which is available to Claude Enterprise organizations only, supplies them. It shows a group whose `name` is `"Engineering"` and whose `source_type` is `"direct"`. Both `created_at` and `updated_at` are timestamp strings:

```json
{
  "created_at": "2024-10-30T23:58:27.427722Z",
  "name": "Engineering",
  "source_type": "direct",
  "updated_at": "2024-10-30T23:58:27.427722Z"
}
```

These are four fields excerpted from the `RBACGroup` object. Sofia copies them into her fixture and makes her date-handling test parse the string form, with six fractional-second digits and a trailing `Z`.